**An unversioned agent reference is resolved at write time**

Leaving `version` off a reference to another agent doesn't mean "always use the newest" in the Claude Managed Agents beta. The API picks whichever version is latest when the reference is written and then stays on it. Two events write the reference: creating the agent that holds the list, and updating that agent with a request that contains the list. An update that leaves the list out doesn't move it. These rules govern the `predefined_agents` lists in `subagents` and `workflows`.